**Q: So once I connect Inkbox, it keeps an eye on the inbox and has the assistant answer new mail while I'm away, right?**

No. The Inkbox listing in the Claude marketplace says the assistant acts only when you ask it to. It names three things the plugin does not do: Inkbox does not watch your inbox in the background, it does not wake the model, and it does not send anything on its own. A new email arriving while you are away will not trigger a reply. If you want new mail read or answered, you ask the assistant, and it then reads and sends from its own inbox.